Lucien operates the gateway that his company's developers use for Claude Code, and he has set spending caps on it. Developers who hit a cap keep messaging him with the same questions: which limit stopped them, and when can they work again?

Claude Code 2.1.225 added gateway spend-limit support to its usage warning. The limit-reached message now names three things: the cap, its reset time and the operator's message. A developer who reaches the limit can read which cap applies, when it resets and what Lucien, as the operator, has written.

One requirement falls on Lucien's side. The feature requires the gateway on 2.1.225, so updating the developers' copies of Claude Code is not enough if the gateway itself still runs an older version.